Aisha runs product for a scheduling service. She'd like Claude to check a calendar without stopping to ask each time, but to pause before it cancels an appointment. She asks her engineers what their MCP connector, the server that exposes the service's tools to Claude, can do about that.

Tool annotations are the relevant signal. A read-only tool carries `readOnlyHint: true`, and a tool that modifies or deletes data carries `destructiveHint: true`. Claude can use these hints to decide when to ask the user for confirmation: read-only tools can run without per-call confirmation, and destructive tools can require it. Her engineers mark the calendar lookup as read-only and the cancellation as destructive.

The hints don't guarantee either outcome. Whether Claude asks can depend on the user's settings, the organization's settings, and the conversation's permission setting, so Aisha shouldn't promise customers one fixed behavior.